A university press on Claude Enterprise has editors using Claude in Microsoft 365, designers using it in Google Slides, and a marketing group using it in Chrome and Slack. The developer building a browser for past sessions wants an "experimental" badge on any tab whose data rests on a beta.

The Compliance API's local and remote session endpoints are stable for Cowork, Claude Code and Claude for Microsoft 365 sessions, so the editors' tab needs no badge. Coverage is in beta for Claude Science, Claude in Chrome, Claude Tag, the new projects experience, and the Claude add-ins for Google Docs, Google Sheets and Google Slides. The Slides, Chrome and Slack (Claude Tag) tabs get the badge.

Local endpoints serve sessions on users' machines or in add-ins, and remote endpoints serve cloud Cowork, Claude Tag and new-projects sessions. Both accept a Compliance Access Key with `read:compliance_user_data`.